A neighborhood tool-lending site checks Claude account login tokens with its own code and downloads the signing keys once, at startup. One day logins begin to fail because new tokens name a key that the site doesn't have.

Signing keys for Sign in with Claude (a Beta Service) rotate, so a saved set of keys can go out of date. An ID token's header names the signing key in `kid` and the algorithm in `alg`, and the site looks for a key matching both. When no key matches, the site fetches the keys again from the `jwks_uri` in the discovery document and repeats the search.

If the fresh set has a matching key, the site verifies the signature with it, using a cryptography library for its language. If there is still no match after that second fetch, the site rejects the ID token.